**Keys rotated, but someone may still be listening**

A newsroom runs a fact-gathering agent on self-hosted Claude Managed Agents. After a compromised sandbox leaked a key, the team revoked and replaced it. An editor asks whether an attacker could still be watching session events.

That is possible. An event stream that was opened with a leaked key or a worker token can stay open until the servers are restarted, even after the credentials have been replaced.

Before restarting, the team must check how its server stores data: a restart erases a server that has no database. For such a server, they weigh closing the lingering streams against losing what the server holds.

Streams opened with a single sign-on token follow a different rule. Such a stream ends a minute after its token expires.